**Q: I'm confused by two similar names in Claude Enterprise. Is the "chat" capability in a custom role the same thing as the "Chat + Claude Code" seat?**

They are separate things. "Chat + Claude Code" is the name of a seat type found on legacy dual-seat Enterprise plans, where it exists alongside the Chat seat. The "chat" capability is something a custom role grants, and it decides whether a member has chat access whenever that member's role is set to "Custom". It applies on any plan, not only dual-seat ones. In practice, a "Custom" member on a Chat + Claude Code seat still can't chat unless their custom role grants the chat capability.